**I keep getting not-found on session links Claude posts in Slack, though coworkers open them fine. My Claude login uses a different email than my Slack login, if that's relevant.**

It's very relevant. To open a Claude Tag session link, sign in to claude.ai with the account that belongs to the organization paired with your Slack workspace. claude.ai then has to work out who you are in Slack. It uses a connected Slack account, and if there isn't one, it falls back to the email address on your Claude account. Since your two emails differ, connect your Slack account first: send `@Claude` a direct message and it prompts you. For a session from a private channel you didn't start, you also need to be added to that channel.